**Q: How long is the document that the Investment Banking plugin's teaser skill lays out, and what are its parts?**

It is one professionally formatted page. The teaser skill in Anthropic's anthropics/financial-services repository organizes a sell-side teaser, the anonymous summary used to gauge buyer interest in a company for sale, into five parts in this order: a header, a company description, investment highlights, a financial summary, and a transaction overview. The skill also sizes the parts. The company description and the transaction overview run 2-3 sentences each, the investment highlights are 4-6 bullet points, and the financial summary appears as a table or a set of key metrics.